Housekeeping on the Claude Files API goes beyond sending files and fetching them. A Ruby cleanup job might go through what is stored, check the details of a file, and remove what is no longer needed. The Anthropic Ruby SDK (version 1.64.0 or later, with no beta header) covers these jobs with `client.files.list`, `client.files.retrieve_metadata` and `client.files.delete`. Paging through the listing is done with `auto_paging_each`.

```ruby
ids = []
client.files.list.auto_paging_each { |file| ids << file.id }
```